In a used-car marketplace's pricing tool, the main agent asks a helper to research comparable listings. Sometimes the answer covers the wrong trim level, and the developer's current workaround starts a fresh helper from nothing.

Subagents in Claude Managed Agents (beta, header `managed-agents-2026-04-01`) handle this better. The agent delegates the task, reads the report and determines for itself what happens next. Each subagent works in a session thread of its own, and that thread stays available until you archive it. The main agent can therefore send the same subagent a follow-up message asking it to redo the comparison for the correct trim.

The developer can list these threads and stream them to watch the research as it happens. A session holds at most 25 child threads at once, counting idle ones.